Requests are stacking up in the inbox of a Claude Enterprise Owner at an engineering consultancy. Project managers want Claude linked to their tools, and one team wants it to update records as well as read them.

These requests belong to the Access decision, which covers surfaces and connectors. Alongside the Owner, it calls for the people who lead or champion the teams using Claude and can describe their daily work and tooling. It also calls for those who answer for data risk and can sign off on connector access.

The Owner prepares three items for that group: which groups get which surfaces and connectors, the phase order, and the workflow behind each write grant. The team asking to update records is requesting a write grant, so its workflow needs to be spelled out. Claude Academy presents this lineup as guidance, not a rule.